**Should the sandbox in an MCP code-execution setup be allowed to open its own network connections?**

It shouldn't. With MCP programmatic tool calling, in which the model writes code that calls tools and a sandbox runs it, the sandbox should have no direct network access. Every external communication goes through the host broker, the part of the MCP host that receives the sandbox's function calls and forwards them to servers. The broker is where authorization and access control are enforced.

Scripts can still use tools under this isolation. They call function stubs that the host injected, and the host picks those calls up over an in-process or stdio channel.